Dictation in Claude Whiteboards, the beta shared board for thinking with Claude, follows your browser's language. The supported languages are Amharic, Chinese (Simplified), Czech, Danish, Dutch, English, French, German, Greek, Hebrew, Hindi, Indonesian, Italian, Japanese, Korean, Norwegian, Polish, Portuguese, Russian, Spanish, Swahili, Swedish, Thai, Turkish, and Ukrainian.